**`BetaContentBlock` versus `BetaContentBlockParam` (Anthropic C# SDK, beta)**

`BetaContentBlock` is the block type that a beta Claude API response contains, and `BetaContentBlockParam` is the block type that a beta request carries. In the C# SDK the first is not assignable to the second, so response blocks cannot be placed straight into a request message. C# also has no `.ToParam()` method for the conversion. A param block is built from the response block's JSON instead.

```csharp
// block is a BetaContentBlock from resp.Content
// Not assignable:  BetaContentBlockParam p = block;
// No such method:  block.ToParam()
var param = new BetaContentBlockParam(block.Json);
```